**A blocked site that the agent still reads**

Nadia builds a market-research agent and blocks a certain website in its network restrictions. Shell commands can no longer reach the site, but the agent still retrieves pages from it with its built-in page-fetching tool, and she suspects a bug.

The restriction she set has a narrower scope. In the TypeScript Agent SDK, `SandboxNetworkConfig` is the object under `network` in the `sandbox` option of `query()`. Its settings apply to sandboxed Bash commands, and they apply when `enabled` is `true` in the parent `SandboxSettings`:

```typescript
sandbox: {
  enabled: true,
  network: { deniedDomains: ["example.com"] }
}
```

These settings do not restrict the WebFetch tool, which uses permission rules instead. To control what WebFetch can retrieve, Nadia has to configure permission rules in addition to the sandbox's network settings.